Anika's translation agency has 24 open leads in HubSpot, yet the list she got back shows five names. She asks where the rest went.

Anthropic's small-business plugin builds that list with its lead-triage skill, which sorts leads by descending composite score and adapts the list size to volume:

- With 10 or fewer leads, it shows all of them.
- With 11–30 leads, it shows the top 5.
- With more than 30 leads, it shows the top 8.

Her 24 leads fall in the middle band. Each entry gives the name, company, score, a one-paragraph talking point and a last activity summary. If a lead's engagement signals are all more than 30 days old, the skill tells Claude to add a flag: *"Engagement signals are stale — approach as cold outreach."*